**Setting up my container's environment. What variable name does the Python SDK expect for the Managed Agents webhook secret?**

The name is `ANTHROPIC_WEBHOOK_SIGNING_KEY`. Set it to the `whsec_`-prefixed signing secret that the Console showed when you created the endpoint. `client.beta.webhooks.unwrap()`, the method that verifies Managed Agents webhook signatures, reads the secret from that variable, so a plain client with no arguments picks it up:

```python
import anthropic

client = anthropic.Anthropic()  # reads ANTHROPIC_WEBHOOK_SIGNING_KEY from env
```

You then call `unwrap()` with the raw request body and the request headers. The secret is displayed only once, at creation, so it has to be stored at that time.